Control over whether members can publish their skills and plugins to the whole organization in Claude rests with the organization's owners. They make the choice in admin settings on claude.ai, picking one of three options named Open, Requires review and Off. That choice governs publishing to the organization's library, the place where everyone in the organization can find and use what members publish.